**Which console scripts Claude Code checks before running**

Claude Code in the terminal performs a check before running two scripts that an admin configures in the Enterprise Admin Console, so admins should review both settings before developers sign in. On the **Telemetry & updates** page, the checked script is the **OTLP headers helper script**. On the **Connection** page, it is the **Helper script**. Neither field takes effect on a computer that doesn't accept commands from the organization.